The Scaling agentic coding guide is Anthropic's enterprise adoption guide. It is a PDF titled "Scaling agentic coding across your organization", hosted on resources.anthropic.com. Along with Common workflows, Best practices, and the blog post "How Anthropic teams use Claude Code", it is one of the four published resources whose patterns the prompts in the Claude Code prompt library are based on.